**Review comments on a launch plan for a Claude plugin with an MCP server**

*Plan under review:* a team on a Claude Enterprise plan hosts a remote Model Context Protocol (MCP) server for log search. Its users work mainly in Claude Code.

**Plan item: "The search tool returns every matching log line."**
Claude Code caps an MCP tool result at 25,000 tokens. The cap can be changed with `MAX_MCP_OUTPUT_TOKENS`, but the tool should be designed to fit within the limit. Please bound the number of lines returned.

**Plan item: "Tool calls time out after 240 seconds everywhere."**
That number belongs to claude.ai and Claude Desktop, where it applies per tool call. In Claude Code the timeout is configurable through `MCP_TOOL_TIMEOUT`. Describe the two cases separately.

**Plan item: "Users install the server, then copy our usage guide into their prompts."**
A plugin removes the second step. Distributing the server inside a plugin bundles it with skills, the instructions that teach Claude how to use the server, and people install both at once. The plugin's `.mcp.json` points at the server the team builds and hosts.

**Plan item: "Any engineer can submit the connector to the directory."**
Anyone on a paid Claude plan can normally submit a connector for directory review, but Team and Enterprise plans work differently: there, an Owner makes the submission. Because this organization is on Enterprise, assign the step to an Owner.